A PowerPoint deck written to disk in a headless managed-agent run is not to be emailed or uploaded by the skill that produced it; that skill's job is to write the file. The convention is labelled "No external sends," and it belongs to the `pptx-author` skill, part of the market-researcher agent plugin in Anthropic's financial-services repository on GitHub.